**Schema locations that must hold no PHI**

Property names, `enum` values, `const` values and `pattern` expressions are the places in a tool schema where protected health information (PHI) must not appear when the tool sets `strict: true`. The reason, as of October 2026, is that the Claude API compiles such a schema, and a compiled schema lacks the PHI protections given to prompts and responses. This limit belongs to strict tool use, the Messages API feature that constrains Claude's tool input to the schema.